# Decision guide: domain entry, block or environment in Claude Tag

Claude Tag admins control which hosts Claude reaches from a Slack channel with domain entries in bundles and with the channel's environment, the compute configuration its sessions run in. Domain entries act on requests that the channel's sandbox sends through Agent Proxy. Match your situation to the setting below.

**Claude names a host that Agent Proxy blocked because nothing allows it.** Add that host as a domain entry and retry. Building the list this way is fine, since you aren't expected to foresee every host.

**Claude shows "blocked by the network egress proxy".** In an Anthropic-hosted environment this text comes from Claude's built-in fetch tool, and adding a domain changes nothing. Give the channel an environment whose network access allows the host.

**The channel can reach a host you want closed.** Add a block. You might allow `*.example.com` while blocking `uploads.example.com`, both within one bundle.

**You also want the fetch tool kept off that host.** In an Anthropic-hosted environment, blocks don't apply to pages the fetch tool opens. Set the environment the channel's sessions use to a network access level below **Full access** and leave the host out. This holds for new sessions.

**You want to stop GitHub API requests or git operations.** A block won't affect them in an Anthropic-hosted environment, where they travel through a separate GitHub proxy.

**You need SSH to a host.** A domain entry can't provide it. Agent Proxy handles HTTP and HTTPS traffic only, and protocols that aren't HTTP can't pass through.